**Runbook: resuming a Claude agent turn that was cut off near a tool call**

This procedure covers agents on the Claude API that use a model with progress updates (beta), such as Claude Sonnet 5.6. Progress updates are notes between tool calls, returned as `thinking` blocks.

**When it applies.** The response stopped on `max_tokens`, `model_context_window_exceeded` or `stop_sequence` shortly after a tool call or a tool result. In that situation the final block can be a progress update that takes the place of the work Claude Sonnet 5.6 did not finish. Responses produced with Resumable Messages turned on contain no such block.

**Steps.**

1. Keep the assistant message exactly as it was returned, including the stand-in block at the end.
2. List every `tool_use` block in that message.
3. Build one `user` message that holds a `tool_result` for each of those blocks.
4. Send the conversation again with the unchanged assistant message followed by the new `user` message.

**Why the displayed text is no substitute.** What an update block shows is only a summary of Claude's note, normally a sentence or two, with no dependable length. Returning the block itself is what gives Claude the full note.

**Checking token use.** An update's note adds to `usage.output_tokens` at its complete length, not the length of the summary, and it is excluded from `thinking_tokens`.

**Related limit.** Because update text is summarized, it is unsuitable for content that must reach the user verbatim during a turn, such as code. For that case, give Claude a tool that sends the user a message.